**What a name like `my-session (2)` means in Claude Code**

A row labeled `my-session (2)` next to a row labeled `my-session` can come from moving the same named conversation to the background another time. Claude Code gained the ability to number the newer row in v2.1.246, leaving the name of the row that was already there unchanged. Older versions reused the exact same name for the added row. This naming behavior is part of agent view, the research-preview list of background sessions that `claude agents` displays.